The commit-push-pr command, a Claude Code command file in the anthropics/claude-code repository, gives Claude four steps to carry out based on the current changes in the repository. They appear under the heading "Your task":

```markdown
1. Create a new branch if on main
2. Create a single commit with an appropriate message
3. Push the branch to origin
4. Create a pull request using `gh pr create`
```

The first step carries a condition, since a new branch is called for when the current branch is main.